**Slug naming rules in product-legal matter-workspace? Can I reuse one from a closed matter?**

Slugs, the short names that identify matters in Anthropic's claude-for-legal product-legal plugin, are lowercase with hyphens, such as `acme-msa-2026`, `zenith-renewal` or `vendor-xyz-nda`. Reuse is checked when you create a matter: `/product-legal:matter-workspace new <slug>` confirms that the slug isn't already present in `matters/<slug>/` or `matters/_archived/<slug>/`, where closed matters go, and asks you to pick a different one if it is. Should the same slug end up in both archived and active matters, the archived one is preserved under `_archived/<slug>/`.